For `gradle run` to launch a Java program that calls the Claude API, the build has to state five things: the plugin (`application`), the repository (`mavenCentral()`), the language level (`JavaLanguageVersion.of(25)`), the Anthropic Java SDK dependency and the class to start (`QuickStart`). The quickstart uses SDK version 3.27.0 and records all five in a file named `build.gradle.kts`.

```kotlin
plugins { application }

repositories { mavenCentral() }

java {
    toolchain { languageVersion = JavaLanguageVersion.of(25) }
}

dependencies {
    implementation("com.anthropic:anthropic-java:3.27.0")
}

application { mainClass = "QuickStart" }
```